# Runtime and the budget cap when Managed Agents tools are asynchronous

A Claude Managed Agents session created with async tools enabled lets the agent work while calls are open, often through scripts that it starts and that make tool calls. This affects both what is billed and how a spending cap behaves.

Runtime follows the session's status. Any time spent `running` counts, including time when the agent merely waits on a script or on a call that the server executes. A call that is waiting for your answer is different: once nothing else runs and the session has gone idle, it adds no runtime.

The `budget` is the cap, and its amount is in cents, so "500" is $5. It has to be set when the session is created, since it can't be added afterward. Reaching it blocks new calls, but it doesn't freeze everything. Open scripts and their open calls can carry on, and a call that you allow still runs. The list cost can therefore end up above the cap. A `user.message` sent while the session is at its budget is rejected with a 400.

Some scripts don't survive the cap. The server ends a script that attempts another call after its first budget error, and it ends scripts that it had paused because the agent has a lot of unread output. Saving them depends on timing: raise or remove the budget before any open call on their thread receives a result. When the open call is one waiting on you, change the budget first and answer second. On a thread where only MCP Tasks are running, the server cancels them and ends their scripts.